Email address comparison in Sign in with Claude (beta) decides whether an existing account has the address in the ID token's `email` claim. It has two steps. First, lowercase only the letters A to Z in both addresses; avoid a built-in case function, since it might change other letters as well. Second, require the two complete addresses to be identical, keeping dots and anything that follows a `+`. When the results differ, the account doesn't hold the user's address, and you leave it unchanged.